**Fetch tool and sandbox commands in Claude Tag**

Claude Tag's built-in fetch tool is one of two ways Claude opens a page in an Anthropic-hosted environment. Pages opened with it follow the environment's network access setting; domain entries, blocked domains, and connectors have no effect on them. The other way is a command Claude runs in the sandbox, such as `curl`. When that command sends its request through Agent Proxy, the network boundary around the sandbox, the Agent Proxy rules decide the outcome.